**Allowed hosts in Claude Managed Agents**

Claude Managed Agents lets each environment be limited to a list of allowed hosts, and requests to any other host are blocked. Anthropic's example is an agent that fixes broken builds, whose list might be just the git host and the package registry. Customers who host the sandbox themselves (the sandbox is where the agent's code runs) set the same limits in their own firewall.